**Our annual meeting with LPs is coming up and I'm dreading the slides. Is there anything on the Claude marketplace that can build the deck from what we already keep in Carta?**

Yes. The Carta Investors plugin on the Claude marketplace includes a skill called carta-agm-deck-builder, which builds a branded slide deck for an AGM (annual general meeting), aimed at a fund's LPs (limited partners). According to the plugin's listing, the skill draws on the fund manager's live Carta fund data. That data includes performance and the NAV (net asset value) trend, benchmarks, portfolio companies, capital deployed and LP geography. The plugin as a whole works via the Carta MCP server.